The `x-api-key` header carries the Admin API key on every Claude Enterprise Admin API request, including the one that lists effective spend limits. The key needs the `read:spend_limits` scope for this GET call, and it should never be shared publicly or checked into source control. The API is in public beta for Enterprise plans with usage credits enabled. This curl command, with the key held in `ANTHROPIC_ADMIN_KEY`, asks for 20 rows per page:

```bash
curl "https://api.anthropic.com/v1/organizations/spend_limits/effective?limit=20" \
  -H "x-api-key: $ANTHROPIC_ADMIN_KEY"
```